Step 2 of the worker-classification skill in Anthropic's employment-legal plugin is titled "Identify the applicable tests". It tells Claude to research the currently operative classification test or tests for each jurisdiction and purpose identified at intake, and to cite the controlling statute, regulation or case. Claude is also to note each rule's effective date and whether it has been recently amended, and to verify currency. Where Claude is uncertain about the current state of the law in a jurisdiction, it is to flag that for attorney verification and not state a test it hasn't confirmed.